**Line count matters in a late tool result**

Sending an 80-line report for a slow call, after first answering it as `"running"`, brings roughly 80 to 160 input tokens of per-line additions from the Claude Messages API, at one or two tokens a line. The running result is affected too, since the API adds short text of its own there and counts it toward input tokens. No application code produces or reads these additions. They are the text that the API adds for async tools.